The session permissions on Claude Models on Google Cloud (Anthropic managed) split into two groups among the predefined Google Cloud IAM roles. `sessions.create` (for `POST /v1/sessions`), `sessions.update`, `sessions.archive` and `sessions.delete` (for `DELETE /v1/sessions/{session_id}`) belong to `roles/claude.admin` and `roles/claude.user`. The read-only `sessions.get` and `sessions.list` (for `GET /v1/sessions`) belong to those two roles and to `roles/claude.viewer`.